**A one-line message or an image as a tool's error result**

Some tool failures fit in a sentence, such as a URL that does not start with `https://`. Others are clearer with a picture, such as a base64 PNG of the failed state alongside a text block. In the Anthropic TypeScript SDK, both cases use the same class with the beta tool runner: pass `ToolError` a string for the first, or an array of content blocks for the second. Image blocks are not sent when the error comes from a browser or computer toolset.

```ts
// short message
throw new ToolError('Invalid input: URL must start with https://');

// text plus image
throw new ToolError([
  { type: 'text', text: 'Screenshot failed' },
  { type: 'image', source: { type: 'base64', data: errorScreenshot, media_type: 'image/png' } },
]);
```